**The signed-in account decides which organizations can pay**

Only organizations that belong to the currently signed-in Claude account can be picked as the payer when a customer links your app. The customer makes that pick, and whichever organization they choose pays for the linked Claude API requests. All of this happens on the Linked billing approval page, served by `auth.claude.com`, where the person signs in if needed and then gives approval. Linked billing belongs to Claude Platform OAuth, which is in beta, so its behavior can change.